Webhook notifications, integrations with external services, lookups of external data, and AI-assisted input support can all be set up for a form by talking with Claude. A user who wants any of these on a Ninout form configures them in chat. The plugin that makes this possible is the Ninout connector, listed in the Claude marketplace as the official connector for the Ninout platform.